**No exit notice for a mode the model never heard about**

If fan-out mode is disabled before its entry text was ever sent, Anthropic's orchestration mode example for Claude Platform (Python, `claude-opus-5-6`) queues no exit notice. After an announcement, disabling it does queue one, held until the next user message and delivered as a mid-conversation system message on models and platforms that support those. Re-enabling the mode before that message arrives discards the queued notice. These rules live in `ModeAgent.set_mode`.

```python
agent = ModeAgent(MODEL)
print(agent.turn(task))   # mode is announced with this turn
agent.set_mode(False)     # exit notice queued, nothing sent yet
print(agent.turn("Briefly summarize what you found above, no fan-out needed."))
```